**Full type resolution on yarn classic**

A yarn classic project that uses the Claude Agent SDK for TypeScript at version 0.3.143 or later should install two packages by hand so that TypeScript types resolve completely.

```bash
yarn add @modelcontextprotocol/sdk @anthropic-ai/sdk
```

Projects on npm, bun or pnpm need no such step, since those package managers auto-install the pair. The issue concerns types only: both packages are bundled, so nothing changes at runtime. The cause is that release 0.3.143 reclassified `@modelcontextprotocol/sdk` and `@anthropic-ai/sdk` as `peerDependencies` where they had been `dependencies`.